A developer building an assistant for a recruiting team asks Claude about interview emails and then picks the answers out of free text with fragile string splitting. In the Claude Agent SDK email agent demo, a TypeScript listener (a script that reacts to email events) avoids that by requesting structured output. It calls `context.callAgent` with a `prompt`, a JSON Schema in `schema` and a `model`, and supplies an interface as the type parameter. A shortened form of the demo's meeting example:

```typescript
interface MeetingDetails {
  isMeetingRequest: boolean;
  title?: string;
}

const details = await context.callAgent<MeetingDetails>({
  prompt: `Is this a meeting request?\nSubject: ${email.subject}\nBody: ${email.body}`,
  schema: {
    type: "object",
    properties: {
      isMeetingRequest: { type: "boolean" },
      title: { type: "string" }
    },
    required: ["isMeetingRequest"]
  },
  model: "sonnet"
});
```

`MeetingDetails` mirrors the schema field for field, and properties absent from `required` are marked optional with `?`. The handler then reads `details.title` as a typed value.